**Can I turn off parallel tool use with programmatic calls?**

*I set `disable_parallel_tool_use: true` in my Claude API requests. Does it carry over when Claude calls my tools from code?*

It doesn't: `disable_parallel_tool_use: true` is not supported with programmatic tool calling. That feature lets Claude run code in a code execution container (tool version `code_execution_20260120` or later) that calls your tools, and the parallel tool use setting is one of its listed incompatibilities. Leave the setting out of requests that rely on programmatic calls. When a response pauses with programmatic `tool_use` blocks, reply with one user message containing a `tool_result` for every pending programmatic call.